**A server label with a colon in it**

While prototyping a calendar assistant, a developer named an MCP server `localhost:8080`, and the label stuck. The assistant reaches that server through the MCP connector. After a switch to Claude Sonnet 5.6, requests that list the server fail with a 400 error.

The name is the problem. With the MCP connector, Claude Sonnet 5.6 rejects a server name that is empty, is too long, or contains an unsupported character, and the colon in `localhost:8080` is unsupported. The 400 error itself gives the limits, so its message shows what a name must meet.

Short names made of ASCII letters, digits, hyphens and underscores, such as `example-mcp`, need no change. For any other names in the project, the developer can test by sending Claude Sonnet 5.6 a request that lists those servers. A rejected server gets renamed in `mcp_servers` and `tools`.